An operations developer, Rafael, is puzzled by his logs. His automated approver says yes to a particular MCP (Model Context Protocol) tool call during a non-interactive Claude Code run, yet the call is refused. He has rewritten the approver twice.

The approver is the tool that he passes with `--permission-prompt-tool`, the flag that names an MCP tool to handle permission prompts in non-interactive mode:

```bash
claude -p --mcp-config ./mcp.json --permission-prompt-tool mcp__permissions__approve "query"
```

That prompt tool has a deliberate limit. It can't approve an MCP tool that is marked as requiring user interaction. When the prompt tool returns `allow` for such a tool, Claude Code converts the result to a deny. This restriction requires Claude Code v2.1.199 or later.

Rafael should check whether the refused tool carries that marking. If it does, no change to his approver will get the call through.